**Our Claude app sometimes ends on a `schema_enforcement_failed` stop and doesn't recover. The partial output often contains the right value. Can the eval give it a pass?**

No. The partial output from an unrecovered `schema_enforcement_failed` stop must never be scored as a pass, even when the fragment looks correct.

Handle that stop the way an eval handles a refusal. It is a graded outcome, so it isn't filed away as an infrastructure error, and it gets a metric of its own. Keeping it separate prevents these stops from being summed with the zeros for cases where the model simply answered incorrectly. The condition matters: this treatment applies when the app does not recover from the stop, so check what your app does after receiving one.